Having text already in the composer when a link opens a new Claude Code session in the Claude mobile app (iOS or Android) takes one URL-encoded value added to `claude://code/new`. It can be left out, and like the rest of the link it depends on the account having access to Claude Code. Two names carry that text: the parameter `q` and its alias `prompt`.

```
claude://code/new?prompt=Fix%20the%20failing%20test
```